data.medicaid.gov supplies Medicaid pharmacy and utilization data to the fraud-detection skill in Anthropic's healthcare repository. It runs a DKAN catalog at `https://data.medicaid.gov/api/1/…`, not the DCAT catalog that data.cms.gov uses. Datasets are resolved by title in the same pattern as on data.cms.gov, but the JSON has a different shape. The skill fetches these datasets on demand, per detector, rather than through the bulk `SOURCES` list in `scripts/fetch-reference.js`.